After Brexit, the United Kingdom has its own version of the EU's General Data Protection Regulation, overseen by the ICO and resembling the EU regime except for UK-specific adequacy. The compliance-check skill in Anthropic's legal plugin gives that description for the law it lists as UK GDPR in its table of other key regulations to monitor. The skill does not provide legal advice and says its compliance assessments should be reviewed by qualified legal professionals.